`max` effort makes Claude Fable 5.2 turns slow and consumes many more tokens than `xhigh`, the level just below it. Effort is the setting for how much the model thinks, calls tools, and spends in time and tokens. Those costs confine `max` to measuring the model's ceiling and to the rare task for which neither time nor tokens matter. It is most reasonably applied to open-ended problems, with scientific discovery and mathematics as examples.